No extra client libraries are allowed in the tiny Java service that writes departure announcements for a ferry operator, so it reaches the Claude API through its own `HttpRequest.Builder`. The service already traces its work with OpenTelemetry, and the developer wants the API's side of each request to join the same trace.

Without the Anthropic SDK, whether over raw HTTP or through another client, the application passes the trace along itself. It injects the trace context of the active span (the record of the operation in progress) into the request headers:

```java
Span span = tracer.spanBuilder("write_announcement").startSpan();
try (Scope scope = span.makeCurrent()) {
    W3CTraceContextPropagator.getInstance()
        .inject(Context.current(), requestBuilder, HttpRequest.Builder::header);
    // build and send the request
} finally {
    span.end();
}
```

`requestBuilder` is the builder of the Claude API request, and `HttpRequest.Builder::header` is the method the propagator uses to set the headers on it.